**Q: Did `bash_20250124` and `text_editor_20250124` add any capabilities over the earlier Claude tool versions? Trying to work out what the upgrade was.**

They added no new functionality. Anthropic released both on February 24, 2025 with the same functionality as their previous versions. What changed was their independence: the release decoupled the bash tool and the text editor tool from the computer use system prompt, so each could be used independently of computer use.

Neither `bash_20250124` nor `text_editor_20250124` required a beta header. That set them apart from the third tool in the release, `computer_20250124`, which did gain new commands and required the `computer-use-2025-01-24` beta header.